An administrator in a Claude Enterprise organization may need to limit who can use a particular plugin, while an engineering team wants its own pipeline to publish that plugin's next version. A third request might be a full inventory of the organization's plugins. One interface handled all of these jobs as of December 14, 2026: the Plugins API, which came out of beta that day.